**Explainer: when a non-promptable Claude product has to answer in sentences**

Some products can't reduce an answer to an ID. A board-game publisher's rules assistant, for instance, has to explain in words whether a player may trade cards out of turn. If the publisher wants this Claude API offering to be non-promptable, meaning its product enforces limits on what end customers send or see, the sentences themselves need a limit.

The guardrail for this case is to use sources the builder controls, and it has two halves. First, Claude answers only from the publisher's own content, here the rulebooks and official errata. Second, the application uses citations to compare each reply with that content, and it does so before the reply reaches the screen. A check that runs after display comes too late to restrict what the player sees.

One technical constraint affects the design. The other output guardrail, structured outputs, has Claude return values for the application's code to look up. A request can use citations or structured outputs, but not both. The rules request therefore uses citations and leaves structured outputs off.

Launch doesn't end the work, because the limit has to be monitored. The publisher watches for replies that go beyond it, such as an answer about a rival's game or a paragraph with no basis in the rulebooks. It also watches how people behave. When a player tries again and again to steer the assistant around its limit, the publisher throttles or blocks that player.